**How do I remove a spend limit through the Claude API?**

*I set a spend limit for my organization and want it gone. Is there an API call for that, or do I have to overwrite it with some huge number?*

There is a dedicated call. The Claude API has a Delete Spend Limit endpoint, part of the beta organization API, and each request deletes one spend limit:

```
DELETE /v1/organizations/spend_limits/{spend_limit_id}
```

Put the ID of the limit in place of `{spend_limit_id}`. Which limits you can remove depends on your organization type. A Claude Enterprise organization can delete per-user overrides. A Claude Console organization can delete its organization and workspace limits (API deletion of those is in an early access preview), but not its `usage_tier` limit.